**Decision guide: workloads still held back from frontier AI**

This guide draws on the views of Meir Amiel, Salesforce's President and Chief Trust and Infrastructure Officer, from an interview Anthropic published on December 18, 2026.

**Is the workload one that organizations hesitate over?** Amiel named three reasons for hesitation, which he called understandable: the data is highly sensitive, the environment is regulated, or the organization's trust requirements are especially high.

**Does the architecture cover both sides?** Amiel held that safeguards against the most serious risks of frontier models must carry the same weight as protection for what customers are accountable for. That second category covers data privacy, regulatory obligations, and customers' ability to run, audit, and attest to their own controls. A design that fixes one problem by creating another is the outcome he said Salesforce wanted to avoid.

**Is the safety monitoring built acceptably?** "Safety monitoring matters, but how you build it matters just as much," Amiel said. He would have security leaders establish which data is analyzed, who has access to it, what is retained, what the review produces, and where the resulting signals end up. The aim he set is stronger safeguards with no loss of the privacy and control enterprises expect.

**Do current designs meet every organization's bar?** Amiel did not claim so. He regarded the design of automated review in Claude's Enterprise Frontier Safeguards as meaningful progress, because it advances safety while preserving customer privacy and control, yet he said there is "still more work to do to meet the full trust expectations of some organizations."

**What would widen adoption?** The opportunity, as Amiel put it, is to keep raising the trust bar across security, privacy, governance, and customer control so that more organizations can use these capabilities safely and with confidence.